**Design note: where tool use examples fit in a Claude API application**

Tool use examples are sample inputs attached to a tool definition through the `input_examples` field. They demonstrate formats, the structure of nested inputs, and the situations in which optional parameters should be sent. This note records how an application with several kinds of tools should apply them.

**Eligible tools.** User-defined tools accept `input_examples`, and so do Anthropic-defined client tools. Server tools do not support examples, and neither do the computer use and browser use toolsets, so those entries go without the field.

**Request path.** No beta header is involved, and the beta namespace is not needed. The field is added to the normal `tools` entry.

**Format.** Each element of the array is an input object. For a `get_weather` tool whose `location` is required and whose `unit` is optional, the field beside `name`, `description` and `input_schema` reads:

```json
"input_examples": [
  {"location": "San Francisco, CA", "unit": "fahrenheit"},
  {"location": "New York, NY"}
]
```

**Cost.** Examples count toward prompt tokens, and the amount depends on their shape.

| Example shape | Added prompt tokens |
|---|---|
| A few flat values | about 100 |
| Nested objects | about 200 |

By these figures, three nested examples add around 600 tokens, which favors a small set in which each sample shows something different.